The data-retention 400 is an `invalid_request_error` that reads "In order to access this model, your organization or workspace must have data retention enabled." Claude Opus 5.6 returns it to an organization or workspace whose retention is too low, unless Anthropic has authorized that organization to use Claude Opus 5.6 with zero data retention (ZDR). Teams that reach the model through a cloud platform may need to turn on 30-day retention there. Neither Claude Opus 5.5 nor Claude Sonnet 5.6 carries this requirement.